**Memo to a new teammate: two signals for the prompt cache**

You will be watching our Claude API prompt caching numbers, so here is how to read them. Prompt caching lowers latency and cost only when the start of a prompt matches a recent request byte for byte. A request that differs near its start loses those savings without any warning.

The first signal is `usage.cache_read_input_tokens` on the response. When it unexpectedly reads zero, you know the cache was not used, but the field says nothing about why. Several ordinary changes can cause it: someone reorders the tools, a template inserts a timestamp into the system prompt, or code edits a message earlier in the conversation. Any one of them breaks the exact match at the beginning of the prompt.

The second signal comes from cache diagnostics, the feature to enable when that count drops. You give the API the `id` of the previous response, and it compares the new request with the earlier one and reports where they parted. The answer points to one of four areas: the model, the system prompt, the tools, or the message history. That tells you which part of our request-building code to open.

Keep both signals in view, because neither replaces the other. Cache diagnostics compares how the two requests are structured, and that comparison is independent of whether the cache was actually hit. To find out whether tokens were read from the cache, look at `usage.cache_read_input_tokens`. To find out what changed between the requests, look at the `diagnostics` field on the response.